A self-hosted environment cannot mount the resources that a Claude Managed Agents deployment configures. A deployment in this beta API pairs an agent with an environment through `environment_id` and can list repositories, files and memory stores in its `resources` array. If that environment is self-hosted and a scheduled run fails for this reason, the deployment is auto-paused: `status` becomes `"paused"`, `paused_reason.type` is `"error"`, and `paused_reason.error.type` reads `self_hosted_resources_unsupported_error`.